"Migrating from Basic to Advanced Hooks", a guide in the plugin-dev toolkit's hook-development skill (anthropics/claude-plugins-official), concludes that moving to prompt-based hooks makes Claude Code plugins "more maintainable, flexible, and powerful." Prompt-based hooks have an LLM reason over natural language criteria. The guide still keeps a role for command hooks, which run scripts: it says to reserve them for deterministic checks and external tool integration.